**Deciding who starts a reusable template**

Priya is building a desktop assistant for a small travel agency. A server she has connected offers a ready-made vacation-planning template, and her first idea is to fire it automatically whenever an agent types the word "trip".

In the Model Context Protocol (MCP), that template is a prompt: a pre-built set of instructions that a server offers for working with specific tools and resources. MCP prompts are user-controlled. They run on explicit invocation by the user rather than through automatic triggering, so Priya's keyword trigger works against the design. The agent should be the one who chooses "Plan a vacation".

How the agent makes that choice is left to Priya. Under MCP version 2026-07-28, implementers are free to build whatever prompt interface feels natural in their application, so she can use a slash command, a button or a menu.